A Java developer at a bike-share operator has several agents cooperating on repair dispatch. One work order never got filed, and she suspects that a tool call was blocked or held. Searching the agents' replies for words like "denied" has found nothing dependable.

In Claude Managed Agents (beta), tool calls that the server denied or paused show up in the `evaluated_permission` field. It appears on three event types: `agent.tool_use`, `agent.mcp_tool_use`, and `agent.custom_tool_use`.

The spelling depends on the SDK language:

```
default:     evaluated_permission
Java, PHP:   evaluatedPermission
C#, Go:      EvaluatedPermission
```

Her Java code should list the session's events and read `evaluatedPermission` on each of those three types. Because hers is a multiagent session, there is one more step: she must also list each thread's events and check the field there, since the missing call may belong to one of the threads.